**Code review: a TypeScript task status type copied from MCP SEP-1686**

A pull request for a Model Context Protocol (MCP) client adds this shape for `tasks/get` responses, taken from the tasks proposal SEP-1686 (created 2025-10-20):

```typescript
{
  taskId: string;
  status: TaskStatus;
  keepAlive: number | null;
  pollFrequency?: number;
  error?: string;
  parentTaskId?: string;
  childTasks?: Array<{
    taskId: string;
    toolName: string;
    arguments?: object;
  }>;
}
```

**Comment 1: the last two fields are speculative.** `parentTaskId` and `childTasks` were sketched for possible future nested tasks, where a parent task requires subtasks. The proposal said only that existing task metadata and the status lifecycle were designed to be forward-compatible with these extensions. The client should not depend on them.

**Comment 2: the sketched flow gives the client work to do.** In the proposal's future-work example, the client finds `childTasks` by polling the parent with `tasks/get`. It then launches each subtask itself through `tools/call`, reusing the pre-generated ID in `_meta`, as in `{taskId: "build-456", parentTaskId: "deploy-123"}`. Each child is polled with `tasks/get`, and `tasks/result` is called on the parent once the parent reports `completed`.

**Comment 3: partial output is unavailable.** The pull request description mentions showing preview data while a task runs. The SEP-1686 task model delivers results only upon completion. Previews, streamed analysis results and reports of completed phases were listed as a future extension that would tie several result notifications or response messages to the same task ID.

**Comment 4: check the authority.** SEP-1686 is a historical record of the experimental feature in the `2025-11-25` specification. The draft specification moves tasks into the `io.modelcontextprotocol/tasks` extension (SEP-2663), so the type should be verified against the current specification.